**Pointing at bundled files without knowing the install folder**

A developer-tools contractor is packaging a Claude Code plugin whose command must run a script shipped alongside it. She cannot know where the plugin will sit on her clients' machines, so she has no path to write down. According to the command-development skill in Anthropic's plugin-dev plugin, plugin commands have access to `${CLAUDE_PLUGIN_ROOT}`, an environment variable that resolves to the plugin's absolute path.

The skill lists four purposes for it: referencing plugin files portably, executing plugin scripts, loading plugin configuration, and accessing plugin templates. She writes the variable at the start of the path and appends the location inside the plugin:

```markdown
---
description: Analyze using plugin script
allowed-tools: Bash(node:*)
---

Run analysis: !`node ${CLAUDE_PLUGIN_ROOT}/scripts/analyze.js $1`

Review results and report findings.
```

The variable supplies the plugin's location, and `/scripts/analyze.js` identifies the file within it.